**Four habits for using persistent memory well**

Checking memory before working something out again, rating whichever memories are used, saving durable facts at the moment they come up, and wording each memory so that semantic search (search by meaning) can retrieve it later: these habits make up good use of Kemory persistent memory. The Kemory Plugin on the Claude marketplace teaches them through its skill named `kemory`.